Someone building a budgeting assistant wants Claude to reason carefully over a household's numbers, wants to read that reasoning, and wants a dial for how hard the model works. One Python SDK call to the Claude API covers all three needs with adaptive thinking, where no fixed reasoning budget is set:

```python
response = client.messages.create(
    model="claude-opus-5-6",
    max_tokens=16000,
    thinking={"type": "adaptive", "display": "summarized"},
    output_config={"effort": "high"},
    messages=[{"role": "user", "content": "I save $27 a week. How much is that after 453 weeks?"}]
)
```

`"type": "adaptive"` selects the mode. `"display": "summarized"` opts in to readable thinking text, which Claude Opus 5.6 otherwise leaves empty. The dial is `output_config.effort`, which takes five values: `low`, `medium`, `high`, `xhigh` and `max`. This example asks for `high`, above the `medium` default of Claude Opus 5.6.